**New to writing skills here. When should I show Claude worked samples in a skill, and what form should they take?**

Show them when the quality of the skill's output depends on seeing examples. The skill-creator skill's output-patterns.md reference, in Anthropic's anthropics/financial-services repository, calls this the Examples Pattern. It consists of providing input/output pairs in the skill: each pair gives a sample input and the output wanted for it. One pair in the reference takes the input "Added user authentication with JWT tokens" and shows a commit message beginning "feat(auth): implement JWT-based authentication" as the output. The Examples Pattern sits alongside the file's other approach, the Template Pattern, which supplies a template for the output format.